**Our upstream refused `context_management`. I assumed `/clear` makes Claude Code send it again, but sometimes it doesn't. What decides this?**

The wording of the error decides it. When an upstream behind an LLM gateway rejects `context_management`, or another `anthropic-beta` value covered by Claude Code's retry by name, Claude Code omits it within the same conversation. That lasts until the conversation ends or Claude Code rebuilds its prompt, for example when the main conversation compacts.

The scope widens if the error message opens with the API's own sentence for the rejection, such as `Unexpected value(s)`, or carries a `beta_header:` token. Then new conversations on the model named in the rejected request omit it as well, even after `/clear`, until Claude Code exits.